**Q: After Claude Code ran a Bash command, it showed me a diff that included a file the command couldn't have touched. Where does that diff come from, and can I trust it?**

That diff comes from change recording, controlled by the Boolean setting `bashEditDiffEnabled` in Claude Code v2.1.269 or later. The setting chooses whether Claude Code notes which files in a Git repository changed while a Bash command was running. When recording is active, the terminal shows their diff after the command finishes, and your PostToolUse Bash hooks receive the list of changed files.

Read the list as "changed during the command", not "changed by the command". An edit made in that same window by another program, or by a different Bash call, can show up too. Write any hook that consumes the list with that in mind.